Custom content documents are the document type in the Claude API's citations feature that gives you more control over citation granularity, the size of the units Claude can cite. Plain text and PDF documents are chunked into sentences automatically, whereas custom content keeps your own content blocks. Bullet points and transcripts are examples of material for which this type is the one to use.